**Q: Someone mentioned a `/claude-api` command for model upgrades. What exactly do I type for Sonnet 5.6, and will it rewrite my files?**

That depends on which of two prompts you give Claude. This one reports what would break on Claude Sonnet 5.6 and tells Claude to leave the code untouched:

```text
/claude-api list what breaks moving to claude-sonnet-5-6. Don’t edit code.
```

This one has Claude migrate an existing project:

```text
/claude-api migrate this project to claude-sonnet-5-6
```

Run the first when you only want a preview, and the second when you want the migration carried out. Both name the target by its model ID, `claude-sonnet-5-6`.